**Picking up where a dropped stream left off**

Priya builds an inbox assistant for a recruiting agency. Its connection to the mail MCP server drops whenever her laptop sleeps, and afterwards the assistant can't tell which messages it has already seen.

The MCP Events extension (SEP-3415, created 2026-10-05, status Final) handles this for push delivery, where a long-lived `events/stream` request delivers events as notifications. Each event notification includes a `cursor`, an opaque, server-defined value marking the subscription's position after that event. Priya's client keeps the latest cursor per subscription and sends it in a new `events/stream` request when it reconnects.

```json
{"jsonrpc":"2.0","method":"notifications/events/event","params":{"eventId":"evt_001","name":"email.received","timestamp":"2026-02-19T15:30:00Z","data":{"messageId":"msg_xyz","from":"dsp@anthropic.com","subject":"MCP spec review"},"cursor":"historyId_99842","_meta":{"io.modelcontextprotocol/subscriptionId":1}}}
```

After this frame she would store `historyId_99842`. Replay is optional per event type: for types that don't support it, the server MAY send `cursor: null`, so her code has to accept that value.